A property management firm has an agent write one monthly maintenance report. The developer built her own loop around it: read the draft, compare it with a checklist, send "fix these gaps", and repeat.

Claude Managed Agents handles this with outcomes. When a session's job is one checkable deliverable, such as an artifact, a report or a PR, the default kickoff is a `user.define_outcome` event instead of `user.message`. The event carries a rubric, meaning the criteria for a finished result. The harness grades each iteration against that rubric, and the agent revises until it passes. Her checklist becomes the rubric in a TypeScript SDK call (beta namespace):

```typescript
await client.beta.sessions.events.send(session.id, {
  events: [{
    type: "user.define_outcome",
    description: "Write the monthly maintenance report as report.md",
    rubric: { type: "text", content: "- Includes a summary table with one row per building" },
  }],
});
```

The optional `max_iterations` field defaults to 3.